`allowlist.yaml` is the admin-controlled allowlist of the Legal Builder Hub plugin in Anthropic's `claude-for-legal` repository, stored at `~/.claude/plugins/config/claude-for-legal/legal-builder-hub/allowlist.yaml`. It declares which registries, publishers and MCP connectors community skills may use, and it is checked before the installer reads any third-party content. It has two modes. The default, `permissive`, warns on anything off-list. The other, `restrictive`, refuses off-list items and is recommended for firm or enterprise deployments.